**Briefing: the tres-ledger-link skill**

The TRES Finance plugin for Claude Code, listed in the anthropics/claude-plugins-community GitHub repository, includes a skill named tres-ledger-link. Its job is to produce a TRES Finance dashboard URL that opens the ledger's Transactions tab with a precise set of filters already applied, such as a date range, wallets, assets, tags, status and amount. The resulting link can be sent to a customer or kept for reuse. The skill is meant for requests that mention a "ledger link", a "dashboard link" or a "filter URL", and for requests to send a customer a link to some filtered view.

**Scope.** Only the Transactions tab is covered. When a user wants a link to Accounting, Roll Forward, Pivot Tables, Cost Basis or Trial Balances, the skill instructs Claude to stop and explain that it does not handle those tabs.

**The address.** Every link starts from the same base:

```
https://<org-subdomain>.tres.finance/ledger
```

Nothing follows `/ledger` in the path, because that bare path is the Transactions tab. Filters come after a `?` as a query string.

**The subdomain.** Claude is told not to ask the user for `<org-subdomain>`. It runs the MCP `get_viewer` query and takes the `orgName` that comes back:

```graphql
query { viewer { orgName } }
```

The final message then names the subdomain that was used, so that a user who sees the wrong one can correct it in one shot.